If Claude's Read or Grep tool in Claude Code refuses to open a file that lies outside your working directories, one setting that produces this refusal is `permissions.blockReadsOutsideWorkingDirectories` with the value `true`. Available from Claude Code v2.1.257, it limits reads by sandboxed shell commands and makes Claude's file tools turn down most reads beyond the working directories. "Most" is the accurate word, because certain files remain readable, and there are cases where sandboxed commands are left out of the block.